Jonas, a freelance translator, keeps Claude Desktop open all day and tends to put off updates for as long as he can. He once looked up from a dictionary to find that the app had closed and reopened, and he wanted some warning the next time.

Claude Desktop v18.57950.1 (2026-12-08) added that warning. Among its general changes was a notification that appears one minute before the app restarts itself to install an overdue update. The notification concerns the case where the update is overdue and the app performs the restart on its own. For Jonas on that version, seeing it means that Claude Desktop will restart in one minute, which gives him that minute to wrap up what he is doing in the app.